# Cold Outreach Sequences in the Small Business Plugin

Anthropic's Small Business plugin gives Claude 44 skills for running a small business. One of them, outreach-composer, includes a reference on sequence patterns. A sequence is a planned series of messages to one person, and each message in it is called a touch. The reference sets structure and cadence for four scenarios: cold outreach, warm or referral outreach, post-meeting follow-up, and re-engagement of a quiet customer. A single rule sits under all four: every message adds something new. The skill's reasoning is that a touch saying only "checking in" teaches the recipient to ignore the sender.

The cold sequence runs to 4 messages over 3 weeks, each with its own angle and a maximum word count. The opening message, on day 0, gives the trigger: why this prospect, why now, and one small ask, within 120 words. On day +4 comes a comparable result, meaning a similar customer and a specific number, within 60 words. Day +11 brings something useful that asks for nothing, within 80 words. The sequence ends on day +21 with a close-out of at most 40 words that says the sender will stop and leaves the door open.

According to the skill, the third message is the one most owners skip and also the one that most often works. It hands the prospect something usable whether or not they ever buy, such as a relevant code change, a seasonal warning or a benchmark. Being the only message in the sequence without a request is what gets it read.

The skill makes a similar claim for the fourth message. A clean "I'll leave it here, reach out anytime" draws more replies than any of the middle touches, because it removes the pressure.